# Experimental extensions in the Model Context Protocol

The Model Context Protocol (MCP) grows partly through extensions, optional additions that define capabilities beyond the core specification. The earliest of their three stages, Experimental, is an incubation pathway. Working Groups and Interest Groups use it to prototype ideas and collaborate on concepts before or alongside a SEP, the proposal that is filed in the main MCP repository to move an extension to Beta.

Experimental work has two possible homes. It can sit under `specification/experimental/` inside an existing `ext-` repository, or it can occupy a repository of its own whose name begins with `experimental-ext-`. In the second case, everything in the repository is Experimental.

Three such repositories show the range of the work. `experimental-ext-interceptors` deals with intercepting, validating and transforming operations, with tool calls and resource reads as examples. `experimental-ext-variants` allows one server to expose several variants of itself so that a client can pick among them. `experimental-ext-tool-annotations` contains draft tool annotations for action metadata and trust.

Ground rules apply to authors, implementers and maintainers. On the authors' side, no experimental extension stands alone, since each needs an associated Working Group or Interest Group. An `experimental-ext-` repository must make its status plain, for instance in its README, and the names of published packages must signal it as well. Implementers should pin to a tag or commit, because compatibility between two revisions of an Experimental extension is not promised. Core Maintainers retain oversight throughout, including the ability to archive or remove an experimental extension.